Consider a team that extended expiry to 9,999 days on its customer-owned Amazon S3 bucket for Enterprise Frontier Safeguards (in beta), then ran a later Terraform apply without supplying the number. The setting drops back to 2,555 days. Because any changed number reaches existing Safety Case files and team responses too, a decrease can expire older files and remove earlier versions. The value to include with each apply is `review_expiry_days`, known as `ReviewExpiryDays` in CloudFormation.